**Q: I want to reproduce the one-tool calendar demo from Anthropic's agent tutorial exactly. Which model, token limit and `tool_choice` does it use?**

The first ring of the Claude Platform tutorial "Build a tool-using agent" uses `claude-opus-5-6`, `max_tokens=1024`, and a `tool_choice` of type `auto` with `disable_parallel_tool_use` set to `True`. The Python request:

```python
response = client.messages.create(
    model="claude-opus-5-6",
    max_tokens=1024,
    tools=tools,
    tool_choice={"type": "auto", "disable_parallel_tool_use": True},
    messages=[
        {
            "role": "user",
            "content": "Schedule a 30-minute sync with alice@example.com and bob@example.com on Monday, March 30, 2026 at 10am.",
        }
    ],
)
```

`client` comes from `anthropic.Anthropic()`, and `tools` is a list with one definition, `create_calendar_event`. The follow-up request that returns the tool result repeats the same four settings and changes only `messages`.